Chats and project files on Claude Enterprise are indexed under an organization's own key only if they are added or updated once that key is in effect. The wait for this is a day at most, counted from when the key was added. A chat started a week after setup is past that delay and is indexed under the key, although it might be missing from search until its next update if both setup and the chat predate December 10, 2026. The feature behind this is CMEK, customer-managed encryption keys.